**After the vote goes against a proposal**

Daniel leads an integrations team, and the Model Context Protocol (MCP) change that he authored has been voted down by the Core Maintainers. His team still needs the problem solved and asks whether the idea is dead.

A Specification Enhancement Proposal (SEP) is marked `rejected` when more than half of the Core Maintainers vote against it, and it does not move forward in its current form. Two routes remain open. The SEP may be revised against the recorded feedback and resubmitted, or it may be answered with a competing SEP.

Daniel's starting point for a revision is the record that the sponsor leaves on the SEP's pull request and in the SEP review queue, which gives the tally, decision, rationale and follow-up.